A script that already pulls records of Anthropic staff viewing your Claude Platform content needs a single edit to pull preservation records instead. Both kinds come from Access Transparency through the Compliance API Activity Feed, and their fields match except for the event type, which leaves the existing parsing code usable. Replace the filter value `anthropic_access` with `cmek_preserve`, as in this curl command:

```bash
curl --fail-with-body -sS -G \
  "https://api.anthropic.com/v1/compliance/activities" \
  --data-urlencode "activity_types[]=cmek_preserve" \
  --data-urlencode "limit=50" \
  -H "x-api-key: $ANTHROPIC_COMPLIANCE_ACCESS_KEY" \
  -H "anthropic-version: 2026-10-21"
```